**Changing the comparison base or scrolling files in the diff panel**

To switch what Claude Code's fullscreen diff panel compares against, press Ctrl+X B. The base moves from this session to uncommitted and then to branch, and the action behind the shortcut is `app:cycleDiffBase`. If the panel lists more files than fit, Ctrl+Up or Meta+Up scrolls the list upward through `app:diffFileListUp`, while Ctrl+Down or Meta+Down scrolls it downward through `app:diffFileListDown`. All three default shortcuts are handled by the built-in mod that also draws the panel, `cc-plugin-diff`.